Two Claude 4.5 models take a fixed thinking budget and have no adaptive thinking, yet only one of them lets a request add effort. The model that combines effort with the budget is Claude Opus 4.5. The model with no effort support, where extended thinking stands alone, is Claude Haiku 4.5. On both, the budget is the `budget_tokens` field of extended thinking, a deprecated Claude Platform setting that uses thinking type `"enabled"`.